Beta is the status of Claude's MCP connector on every model. The feature lets Claude use tools on remote Model Context Protocol (MCP) servers. Three platforms offer it through two APIs, for all models:

| Platform | Messages API | Managed Agents |
| --- | --- | --- |
| Claude API | Beta | Beta |
| Claude Platform on AWS | Beta | Beta |
| Claude Models on Google Cloud (Anthropic managed) | Beta | Beta |